# Watching monitors and alerts with Claude Tag

Operations and on-call teams can use Claude Tag to watch their monitoring dashboards and alert channels from Slack. Claude either checks dashboards on a schedule or investigates alerts as they arrive, so that the team sees one line per issue.

## What a monitor is

A monitor is an automated check that runs in a tool such as Datadog or PagerDuty. When a metric crosses a threshold, the monitor fires an alert. Claude Tag works on both the dashboards and the alerts that monitors produce.

## How a request travels

The work starts with a monitor-watch prompt, which is an ordinary Slack message that mentions `@Claude`. It is pasted in the channel that receives the alerts. Claude then checks the connected dashboards or looks into the alert. Progress updates appear in that thread while Claude works, and the findings are posted in the same thread.

## Three kinds of result

The wording of the prompt decides what Claude Tag returns. There are three patterns:

1. **A scheduled check**, which reports one line for each service.
2. **A single diagnosis**, which covers one alert.
3. **A standing watch**, which posts only changes.

## The connection underneath

All three patterns depend on the channel having a Monitoring connection. Datadog, Sentry and PagerDuty are examples. This connection is required, because it is how Claude reads dashboards and alert state.